A restaurant manager checks his Public investments during short breaks and is tired of hopping between an investing app on his phone and Claude on his laptop. He also has no interest in learning commands or special syntax. The Claude marketplace listing for Public Holdings, a connector that brings a Public portfolio into Claude, addresses both complaints. In its words: "Bypass the friction of switching apps, and execute your entire investing strategy with simple prompts in plain English." A prompt here is simply the message that a user types to Claude. The claim has two parts: the work stays in one place, and ordinary English is the way to ask for it. That promise is the listing's own description of the connector.